**Q: Our IT team wants proof that the Claude Code binary on our Macs and Windows PCs really comes from Anthropic. Is there a code signature we can check?**

Yes. Each Claude Code release has a GPG-signed manifest of checksums, and individual binaries also carry platform-native code signatures where the platform supports them.

On macOS, the `claude` binary is signed by "Anthropic PBC" and notarized by Apple. Check it with:

```bash
codesign --verify --verbose ./claude
```

On Windows, `claude.exe` is signed by "Anthropic, PBC", with a comma in the name. Check it in PowerShell with:

```powershell
Get-AuthenticodeSignature .\claude.exe
```

Both commands assume the binary is in the current directory. Linux is the exception, because its Claude Code binaries are not individually code-signed.